**Domains left without a single sign-on route**

Verified domains can have their single sign-on routed through an identity provider connection. If that connection is deleted from the parent organization, the domains end up with no route at all. To see which domains were affected, query the Claude Compliance API with GET `/v1/compliance/activities`, find the `org_idp_connection_deleted` activity for the connection, and read its list of domain strings. That optional list is called `unrouted_domains`.